**Vault attached, token valid, yet my MCP server sees requests with no credentials from the Managed Agents session. Why?**

Check whether the URLs match. Claude Managed Agents picks a vault credential by comparing its `mcp_server_url` with the URL of the MCP server the agent declares. Three differences break that match: a different path, a different subdomain, or a non-default port. A credential keyed to `https://mcp.linear.app` has a different path from a server declared at `https://mcp.linear.app/mcp`, for example. When no credential matches, the connection is attempted unauthenticated, which fits what your server is seeing. Host casing, trailing slashes and explicit default ports are normalized away, so concentrate on path, subdomain and port.